**What `write:plugins` permits**

`write:plugins` authorizes the modifying side of the Plugins API, the Admin API's interface to Claude Enterprise plugins and plugin marketplaces. On an Enterprise Admin API key it allows:

- creating, changing and deleting plugins
- changing a plugin's installation settings
- changing a marketplace's settings

A Compliance Access Key stays on the viewing side. With `read:compliance_org_data`, and while the Compliance API is on, it can call the read endpoints and nothing more.